At the close of a summer internship program, the CTO of a wine-label design tool has two cleanups in mind: take departed interns out of the Anthropic organization, and withdraw invitations that nobody accepted. She wants both in a short shell session.

The `ant` CLI exposes the Admin API, which manages the organization, under `ant beta:organization`. Members and invites are two command groups:

- `ant beta:organization:users` has `list`, `update` and `remove`, backed by `/v1/organizations/users`.
- `ant beta:organization:invites` has `create`, `list` and `delete`, backed by `/v1/organizations/invites`.

She starts by looking at both:

```bash
ant beta:organization:users list
ant beta:organization:invites list
```

Then `users remove` handles the interns and `invites delete` handles the stale invitations. On these two lists, `--limit` caps the results, so `--limit 10` would hide everyone past the tenth. Most other `ant` list commands treat `--limit` as the page size.